When a virtual camera (custom video fed into a meeting) shows nothing in the Zoom Meeting SDK for Windows, the join parameters are the place to look. The "Send Raw Data (Virtual Camera & Microphone)" guide in the Zoom plugin, from anthropics/knowledge-work-plugins, lists this symptom as "No video showing" and traces it to `isVideoOff = true`. The remedy it gives is `isVideoOff = false`:

```cpp
params.isVideoOff = false;  // Video ON to use virtual camera
```